**What analytics-type tools come with Fundraise Up for Organizations? I need the exact names.**

The closest match is the group of insights tools. Fundraise Up for Organizations, a plugin in the Claude marketplace that connects an AI assistant to an organization's fundraising data, includes ten of them, and every name starts with `get_insights_`:

```
get_insights_agentic_giving
get_insights_breakdown
get_insights_day_time
get_insights_elements
get_insights_fundraisers
get_insights_performance
get_insights_retention
get_insights_timeseries
get_insights_url
get_insights_utm
```

These ten are part of the plugin's 24 tools in total. The listing gives the names only, without describing the inputs or outputs of each tool.